Bucket activation in Enterprise Frontier Safeguards (EFS) can be refused after a platform deletes the customer's user profile. The fix starts with deleting the bucket's registration. The platform then registers the customer's bucket again, this time with the customer's current user profile and a new bucket name. As the last step, it gives the customer the new file and commands from **Finish setup**.